The "Analyze Photo with Claude" control, which sends images to Claude for analysis in Claude for iOS, is added to Control Center on iOS 18 and above as follows:

1. Open Control Center. Swipe down from the top-right corner on iPhones with Face ID, or swipe up from the bottom on iPhones with a Home button.
2. Tap the Add button (plus sign) at the top left.
3. Tap "Add a Control" at the bottom to open the controls gallery.
4. Tap "Analyze Photo with Claude".
5. Drag the control to a preferred position if desired.
6. Swipe up from the bottom center to close Control Center.